Elena, a network engineer, is tightening outbound firewall rules for every pod in a cluster, and her template denies access to the cloud metadata server. One pod carries the company's Claude Code traffic and gets its cloud credentials through workload identity.

That pod needs an exception. If you add your own egress controls around Claude apps gateway, let the gateway reach the metadata server whenever it uses instance-metadata credentials such as workload identity.

The exception is separate from the gateway's server-side request forgery (SSRF) guard. The guard covers requests to the identity provider, OTLP collectors, and `provider: anthropic` upstreams. It blocks cloud-metadata addresses for those requests and pins each connection to the resolved IP, so they can't be redirected to metadata endpoints. Elena should add an allow rule from the gateway pod to the metadata server before applying her template.